Aisha has prepared the Entra app registration and role assignments, and now she wants her school district's staff to reach Microsoft Foundry from Word with their own logins. What remains is telling the add-in to stop expecting a shared secret.

Keyless Foundry sign-in for the Claude add-in for Microsoft 365 is configured by five parameters in the manifest URL, with no `azure_api_key`:

| Parameter | Value |
| - | - |
| `azure_resource_name` | The Foundry resource name |
| `entra_sso` | `1` |
| `graph_client_id` | The application (client) ID of the Entra app registration |
| `entra_scope` | `https://cognitiveservices.azure.com/.default` |
| `gateway_auth_source` | `entra` |

The manifest is the file that deploys the add-in. Once `gateway_auth_source=entra` is set, the add-in ignores any `azure_api_key` it receives, because the administrator chose keyless sign-in. Users already connected with the key keep that connection until they log out.